The self-improving agent loop at ABC Legal, built on Claude Managed Agents, gives each of three agents its own task and cadence. The Initial Agent does the work, usually in real time as a job comes in or a document comes back, and records an audit trail of each action. The Harvester runs hourly or daily and collects human feedback from Slack, making each thread reply or emoji reaction a labeled data point. The Tuner runs weekly and proposes a change to the prompt or config, not the model's weights. It only drafts; a human reviews and merges the pull request.